**Fields of a `plugin_marketplace_validation_report`**

An object of type `plugin_marketplace_validation_report` is what the Claude Enterprise Plugins API sends back after checking plugin marketplace content, in identical form from `validate_repository` and `validate_archive`. Besides `type`, it holds eight fields: `valid`, `ref`, `commit_sha`, `total_plugin_count`, `manifest_error`, `manifest_error_code`, `plugin_errors` and `plugin_warnings`. The two `manifest_` fields are filled in when nothing could be validated, which happens if the source was unreadable or if `marketplace.json` is missing, malformed, or over a limit.